**The NDA triage output from Claude Cowork is decent, but it doesn't look like what our team writes, and I never know which parts to double-check. Any fixes?**

Each complaint has a simple fix. For format and tone, drop an example you like into the working folder, the folder holding your playbook and template, and Claude matches its structure and voice. For knowing where to focus, add this line to your triage prompt:

```
flag anything you're not confident about
```

Claude then marks the points it is unsure of, which tells you where to look first when you review the draft. The two practices can be used together on the same NDA.